**Claude Code rate limit recommendations for teams of up to 50 users**

The rate limit recommendations for Claude Code in a Claude Console (API) organization give per-user figures in tokens per minute (TPM) and requests per minute (RPM), based on team size. The three smallest bands are:

| Team size | TPM per user | RPM per user |
| - | - | - |
| 1-5 users | 200k-300k | 5-7 |
| 5-20 users | 100k-150k | 2.5-3.5 |
| 20-50 users | 50k-75k | 1.25-1.75 |

These figures are for planning. The limits themselves apply at the organization level, not to each individual user.